Chat attachments in claude.ai are sometimes stored as extracted text, as happens with some Word, PowerPoint, and PDF uploads. For those attachments, Anthropic's Compliance API does not include the original file. A request to the file content endpoint returns the extracted text instead, so an integration should be ready to receive text rather than the document in its uploaded format.